**True or false: four claims about missed and skipped triggers**

These statements concern scheduled deployments in Claude Managed Agents (beta header `managed-agents-2026-04-01`). A deployment starts an agent session on a cron schedule, and each trigger attempt normally leaves a record called a deployment run. SDK calls are shown in Python.

**1. "Pausing a deployment stops the session that it started ten minutes ago."**
False. `client.beta.deployments.pause(id)` suppresses scheduled triggers from that point forward and nothing else. A session already in progress keeps going, and `client.beta.deployments.run(id)` can still start a manual run during the pause.

**2. "After five paused nights, unpausing a nightly deployment starts five sessions."**
False. Missed triggers are not backfilled. `client.beta.deployments.unpause(id)` picks the schedule up at the next scheduled occurrence, and the five skipped nights never run.

**3. "A trigger that is rate-limited waits for the next occurrence."**
True. The platform immediately records a run with `session_rate_limited_error` and makes no retry. For a weekly schedule, the next attempt is the following week's. This rule covers the creation of the session only. When API calls made inside a session meet rate limits, the session itself handles them.

**4. "If someone deletes the agent, a failed run will show it."**
False. Deleting the agent has no immediate effect on the deployment's state. At the next scheduled trigger, the platform finds the agent missing and archives the deployment, which is a terminal state. That trigger writes no deployment run, and no sessions are created afterward, so a search through failed runs turns up nothing about the deletion.